Every week someone on Ngozi's accounting team asks Claude to reserve space for the Monday meeting, and every few weeks the person forgets to include the time. The team already books through an MCP server with two tools.

A message that people send often should be an MCP prompt, which is a saved message on the server. People pick it instead of retyping it, so nobody leaves out a detail. The developer writes a function in the server's code that returns:

"Book a room for our team meeting next Monday at 10 a.m."

In Claude Code, a teammate types `/` and picks the prompt from the list of commands; in the Claude app it appears in a menu. The prompt itself changes nothing. Claude then calls the tools `find_available_rooms` and `book_room` to do the booking.